**Won't removing the STS host break sign-in?**

*Claude Tag assumes our IAM role through STS, so surely `sts.amazonaws.com` has to stay in Allowed hosts permanently?*

It doesn't. The sign-in goes to the AWS Security Token Service (STS) from Anthropic's side and needs no **Allowed hosts** entry. You list `sts.amazonaws.com` only for the first connectivity check, which is a request Claude itself sends to that host.

Leaving it in place afterwards carries a risk. While the host is listed, Claude can send any STS request signed with the role's credentials. If your role is allowed to assume another role, the credentials that AWS returns are readable in Claude's sandbox. Remove the host in the connection's **Edit connection** dialog after the check passes.